`flagged_messages:read` is an OAuth scope on Claude Platform that grants access to the Safety Cases API endpoint that reads a flagged message from any workspace in the organization. A Workload Identity Federation rule with this scope has three requirements:

- Its service account needs the `admin` organization role.
- An organization admin must create it in the Claude Console.
- Only an organization admin can edit it or change its issuer's signing keys.